**Q: How many documents come out of Anthropic's `k12-lesson-differentiation` skill, and do I have to request them one at a time?**

You get four documents, and they arrive together in a single output turn. One is a teacher-facing differentiation plan, meant for you. The other three are student-ready tier documents, one each for students below, at and above grade-level proficiency. All four are editable and printable.

The skill, which is included with Claude for Teachers, writes the content that the tiers share only once. That design keeps the tiers from drifting apart, so the core content stays consistent across the below, at and above versions of the lesson.